Three steps link a TypeScript program to a local Model Context Protocol (MCP) server for use with the Anthropic TypeScript SDK's beta MCP helpers. First, build a transport that names the server command. Second, build a client with a name and a version. Third, await the client's `connect` call with the transport as its argument. The classes involved come from `@modelcontextprotocol/sdk` rather than from the Anthropic package: `StdioClientTransport` for the transport and `Client` for the client.

```typescript
import { StdioClientTransport } from "@modelcontextprotocol/sdk/client/stdio.js";
import { Client } from "@modelcontextprotocol/sdk/client/index.js";

const transport = new StdioClientTransport({ command: "mcp-server", args: [] }); // step 1
const mcpClient = new Client({ name: "my-client", version: "1.0.0" }); // step 2
await mcpClient.connect(transport); // step 3
```